**Q: Our PHP service already does distributed tracing with OpenTelemetry. Do I need to wrap each Claude call in a span by hand?**

You don't. Once your application has registered an OpenTelemetry tracer provider, the Anthropic PHP SDK produces a span for every request it sends to the Claude API. The condition to check is that registration: the SDK's span emission is tied to your application having a tracer provider in place. Getting those spans into your observability platform is covered by the guide "Set up OpenTelemetry with the Anthropic SDK".